**If Claude filters tool output in code before "seeing" it, won't answer quality drop? I'd rather pay for the tokens than lose accuracy.**

The reported result points the other way. The feature you're describing is programmatic tool calling on the Claude API: Claude runs several tool calls from code, and only the filtered result enters its context. Its documentation reports 24% fewer input tokens on agentic search benchmarks, along with a higher score, so quality went up on those benchmarks while input shrank.

It suits agents that make several tool calls and need only part of what comes back. Those figures come from agentic search benchmarks, so test on your own tasks and judge the change by its net effect on cost.